**Reading the rows of the Get Plugin Usage report**

The Claude API's beta organization analytics group includes Get Plugin Usage, called as `GET /v1/organizations/analytics/plugins`. It reports how often an organization's plugins are installed and invoked across three surfaces: Claude Code, Cowork, and Chat and Cowork unified, which is the name for Cowork's features inside claude.ai chat. Results are paginated and sorted by plugin name, and the API key must carry the `read:analytics` scope.

Most rows describe one plugin, identified by `plugin_name`. Two values of that field need a different reading.

The first is `third-party`. No plugin by that name is being measured. The row is an aggregate bucket for plugin activity, from any surface, that the reporting client sent without a plugin name. A plugin that the organization built itself can consequently be counted in two places: in its own named row when the client supplied the name, and in `third-party` when the client did not.

The second is `anthropic-skills`, which is usually not something that members installed. The Claude desktop app adds skills to some of the Cowork and Claude Code sessions it runs, and use of those skills is collected under this name. Anthropic's built-in skills and skills enabled on a member's account are examples.

Some activity has no row at all. When skill use is recorded without any plugin, the report omits it, and `third-party` does not absorb it, since that bucket is for plugins whose name was missing. Outside the desktop sessions described above, the omitted activity can include skills enabled on a member's account. The analytics `/skills` endpoint is the one that tracks skill use.